Four cost fixes bundled into one commit yield a single before-and-after number, with no way to say which fix produced it. Claude API cost work done through `/claude-api cost-optimize` keeps effects attributable by splitting the changes. A reviewer sees each cost lever on its own, marked *applied and measured*, *proposed*, or *needs an eval*. The rule behind this layout is one diff per lever.